`_meta.ui.csp` holds the fields in which an MCP App in Claude declares what its view loads. A view is one rendered instance of the app's UI. The `frameDomains` field covers the origins of embedded sites, the websites that the view loads in an `<iframe>`. The other `_meta.ui.csp` fields serve a different purpose: they cover the requests and assets that the view itself loads.